**Stating a Claude Code version range in a plugin manifest**

To name a range of Claude Code versions in a plugin manifest, write a semver range like `">=2.1.0"` as the `claude-code` value inside `engines`. Anything that doesn't parse as a semver range has no effect when the plugin loads. `claude plugin validate` points out the bad value with the message `Must be a version range such as ">=2.1.0"; got "<value>". It will be ignored at load time.`